**Can I export a chat from the Claude for M365 add-in and import it again later?**

You can export it, but you can't import it. In the Claude for M365 add-in, **⋮ > Download Transcript** saves a conversation as a file for your records. The file can't be loaded back into the add-in, so it won't put the chat back in your history.

It may not be word for word either. For a long conversation, the file can hold summaries in place of some earlier messages. A transcript is still worth downloading for any conversation you need on Windows, where a Microsoft 365 update can open the add-in on empty storage and earlier chats stop being listed.